**One key, two EFS regions: counting the grants**

Picture a platform whose single Cloud KMS key serves both `us` and `eu` under Enterprise Frontier Safeguards (EFS, beta) for Claude on Google Cloud. It needs four grants: two roles for each region's EFS key service address, where `ar-us` or `ar-eu` (or `ar-global` for `global`) identifies the region. The roles are `roles/cloudkms.cryptoKeyEncrypterDecrypter` and `roles/cloudkms.viewer`. Each grant is one run of `gcloud kms keys add-iam-policy-binding`, such as this one for `eu`:

```bash
gcloud kms keys add-iam-policy-binding KEY \
  --project=KEY_PROJECT_ID --keyring=KEY_RING --location=LOCATION \
  --member=serviceAccount:cmek-service@pinnacle-antfort-ar-eu.iam.gserviceaccount.com \
  --role=roles/cloudkms.viewer
```